OpenTelemetry (OTel) support in Claude Platform has no model restriction: it is available on every model. OTel is a vendor-neutral standard, supported by most observability platforms, that records a request as a trace made of steps called spans. Coverage varies by platform instead of by model. Messages API tracing is available on all seven supported platforms, while Managed Agents tracing is listed for the Claude API, Claude Platform on AWS and Claude Models on Google Cloud (Anthropic managed).